**Q: Exact skill names in the TrueGradient Planning Analysis plugin?**

There are five, and each name starts with `truegradient-`:

- `truegradient-forecast-accuracy`
- `truegradient-forecast-change`
- `truegradient-forecast-lookup`
- `truegradient-forecast-risk`
- `truegradient-supply-inventory`

Four of them deal with forecasts: measuring accuracy and bias, comparing forecast families, looking up figures, and ranking risk. The fifth, `truegradient-supply-inventory`, handles supply and inventory questions. All five ship together in the TrueGradient Planning Analysis plugin, which is listed in the Claude plugin marketplace and requires the TrueGradient connector.